# Lab exercise: probe a read-only memory store with three tools

**Goal.** Predict what each tool can do to a read-only memory store in a Claude Managed Agents (beta) self-hosted sandbox.

**Setup.** A store named "User Preferences" is attached with `access: "read_only"`. The worker, your process that downloads and syncs stores, has written it to `/mnt/memory/user-preferences/`, including a file `units.md`. The agent has `write`, `edit` and `bash`.

**Trial 1: `edit` on `units.md`.** The tool refuses, because the file is inside a read-only store's directory.

**Trial 2: `write` to the same path.** It refuses too.

**Trial 3: a shell command through `bash`.**

```bash
echo "Use metric units." >> /mnt/memory/user-preferences/units.md
```

Nothing blocks this locally, and the file now has the extra line. A custom tool or an MCP server that you serve from the sandbox could do the same.

**Check the store.** It is unchanged, since the worker never uploads anything from a read-only store's directory. The access mode guards the store fully and the local copy only partly.

**Check the file after more syncs.** The extra line remains. Two events end it. If that memory gets a new version in the store, the next sync overwrites the file with it. When the worker finishes with the session, it removes the directory.

**Make trial 3 impossible.** Disable `bash` for that agent, and give it no custom tools or MCP servers that write to the sandbox's filesystem. Don't try a read-only volume at the store's path, because that makes the work item fail.